**Exit code 0 in Claude Code hooks**

Exit code 0 marks a Claude Code hook run as a success. Claude Code applies whatever valid JSON output fields the hook wrote to stdout, and the action that triggered the hook, such as a tool call, goes ahead unless those fields block or deny it. Hooks that start a background process are an exception to this rule. This is also the intended code for a hook that prints JSON for structured control, so a script can deny an action through its fields while still finishing with `exit 0`.